`notifications/tools/list_changed` and `notifications/resources/updated` invalidate cached responses in the Model Context Protocol (MCP), specification version 2026-07-28. When a relevant notification reaches the client while a cached response is still fresh under its `ttlMs` time-to-live, that response should be considered immediately stale. The first notification invalidates a cached `tools/list` result. The second invalidates a cached `resources/read` result when it concerns that resource or one of its sub-resources.